**Q: I already approved version one of a quote in Claude for Manufacturing. I assume the revised version still needs my sign-off before it goes out?**

That's right. Under the quote-build skill, a second version of an approved quote is not pre-approved, and every revision passes through the same gate as the original. The rule is that nothing reaches a customer without the estimator releasing it: Claude drafts the quote and shows it with its cost basis, and a person sends it. In Chain 1, the plugin's step-by-step quoting sequence, this release is the fourth approval gate and falls at step 11.